**The Claude API refused a screenshot my desktop driver returned. Wasn't the toolset supposed to fit it to the model?**

It wasn't. The computer toolset, in beta in the Claude Python and TypeScript SDKs, doesn't resize images. The API rejects any image over the limits of the model you're calling, so sizing is the driver's responsibility. That covers both tools that return an image, `screenshot` and `zoom`, each of which returns a `BetaScreenshotResult` that Claude reads as one image block. Bring the image within the model's limits inside your driver before you return it.